Two colleagues building a subtitle-generation product keep talking past each other. One says "our machines" and means the place where commands touch the video files. The other means the place where the agent's conversation is kept.

Each is describing one of the two parts of Claude Managed Agents that you can host. The first is the sandboxes: containers, VMs, or other isolated workspaces in which an agent's tools run commands and work on files. The second is the service, made up of the API, the agent loop, and the storage for agents, sessions, and session history.

Naming the part settles the choice. Moving only the file-handling side in-house means self-hosted sandboxes, with Anthropic still running the service. Taking on the history and the loop as well means self-hosted Managed Agents, which you access by asking your Anthropic account team.